**Building the job that loads Claude for Government audit events into Splunk**

A team looking for a ready-made add-on to bring Claude for Government audit events into Splunk will not find one. The approach is to run a small scheduled job instead. On each run it polls the Compliance API from a saved time watermark, pages through the results, sends every event to Splunk's HTTP ingest endpoint, and then updates the watermark. This watermark-based polling pattern is the reference implementation for a Splunk HTTP Event Collector job.